**Our legacy ML router gets called from a dozen internal services. If Claude takes over the classifying, must the new function look like Anthropic's sample?**

No. When a traditional ML automation already routes your tickets, write the function that wraps the Claude call with the signature that automation has now. Anthropic's ticket routing guide says to follow your existing signature in that situation.

The example signature is a starting point for teams without such an automation. In Python it looks like this:

```python
def classify_support_request(ticket_contents):
    ...
    return summary, intent
```

It takes the ticket text as a string and returns a one-sentence summary plus the intent, the category label. For your project, keep the inputs and outputs that your services already use, and put the prompt, the Claude API request and the response parsing inside that function.